The `set` method on `client.beta.organization.spend_limits` in the Python SDK writes a per-user override: a spend limit for a single Claude Enterprise member. It takes a `scope` that identifies the user, an `amount` and a `period`. Give `amount` as a decimal string in minor units such as cents. The object that comes back has `id` and `amount`. An Enterprise Admin API key with the `write:spend_limits` scope is required.

```python
client = anthropic.Anthropic()

spend_limit = client.beta.organization.spend_limits.set(
    scope={"type": "user", "user_id": "user_01AbCdEfGh"},
    amount="500000",
    period="monthly",
)

print(f"id: {spend_limit.id}")
print(f"amount: {spend_limit.amount}")
```